**What's the response deadline for an Anthropic org webhook receiver? And does it have to be a 200 exactly?**

The deadline is 5 seconds, and any status in the `2xx` range is accepted. For organization webhooks (beta on the Claude API), Anthropic counts everything else as a failed delivery attempt: a status outside `2xx`, or no response within the limit.

Design the receiver so the acknowledgment goes out first and slow work happens after it. If an `external_storage.failed` event makes you look up the bucket's status, for example, return the `2xx` and then run the lookup. Failed attempts have a cost: Anthropic drops an event when every attempt fails, and it disables an endpoint whose deliveries keep failing.